A logistics company's IT team wants to script the way Claude gets access to its shipment-tracking systems, and an engineer is checking whether the company can call an API for this at all before she writes any code.

The Claude Tag API on Claude Platform covers this work, including managing the credentials stored in a Claude Tag Bundle. Her first check is the plan: the API is open only to Claude Enterprise organizations, so the project depends on the company having one. Her second check is the release stage. The Claude Tag API is in beta, and the beta header value that goes with it is `experimental-claude-tag-2026-10-21`. She copies that string exactly into her script's settings and records the feature as beta in the project plan.